Two founders want to build a program that joins their customers' Zoom calls unattended and writes up notes afterward. One of them has embedded Zoom meetings in an app before and suggests reusing the same toolkit.

That plan conflicts with a warning in the AI Companion reference of the partner-built Zoom plugin for Claude, which lives in Anthropic's knowledge-work-plugins repository. The reference says: "The Meeting SDK is for human use cases only. It does NOT support bots or AI notetakers." An unattended note-taking program is exactly the case it rules out.

For bot or automated AI processing, the reference says to use **rtms** instead, which it lists as the route for real-time transcript access. It also notes that the Zoom Meeting SDK gives no transcript access, and it points to the REST API or RTMS for transcripts.